`--beta` is the `ant` CLI flag that attaches a beta header to a Claude API call made with `ant beta:messages create`. Passing `interleaved-thinking-2025-05-14` enables thinking between tool calls under manual extended thinking (`type: enabled` with `budget_tokens`). The request body follows as YAML in a heredoc. This example targets Claude Haiku 4.5; the header also works on Claude Opus 4.5, Claude Sonnet 4.5 and Claude Sonnet 4.6, where it is deprecated.

```bash
ant beta:messages create --beta interleaved-thinking-2025-05-14 <<'YAML'
model: claude-haiku-4-5-20251001
max_tokens: 16000
thinking:
  type: enabled
  budget_tokens: 10000
tools:
  - name: database_query
    description: Query the product database.
    input_schema:
      type: object
      properties:
        query:
          type: string
          description: The database query.
      required:
        - query
messages:
  - role: user
    content: "How many units of product A are in stock?"
YAML
```